Which scope should the operator add, and how is a different audience tried, when the authorization server is Keycloak? For a self-hosted Claude Managed Agents deployment, the operator adds `roles` and must see it get `invalid_scope`. The different audience needs no extra step beyond editing the MCP server's URL in the mapper of every scope. Both checks belong to the tests for accepting grants, which are run, together with the operator's share of them, before the realm goes into use.